**Q: One customer sent us a PDF drawing and another sent only a STEP file. How does the claude-for-manufacturing intake form classify each, and what happens next?**

The field involved is `geometry_path`, which decides what the `rfq-to-quote` skill can do at its design step. The line with the PDF drawing is `C2`, the normal case. `C2` applies when the package holds a drawing as a PDF, an image, or a text extract of one, and the part is built from that drawing.

The line with only a STEP file is `C1`, which applies to a STEP or other 3D file with no drawing. The file is imported and read, and nothing is generated. One warning applies to this path: STEP import is unverified.